CMEK, short for customer-managed encryption key, is a key that an organization attaches on Anthropic's platform, and the attachment depends on two preparations. First, the Compliance API should be turned on. Second, the organization should confirm that Anthropic has approved it for Access Transparency, the feature that records human access to covered content by Anthropic personnel. Both belong before the attach step. If either one is missing, Anthropic can refuse to attach the key.